Output styles in Claude Code are set by running `/config`. The Explanatory style has Claude explain frameworks and patterns as it works, which is great for new codebases. The Learning style has Claude coach you through changes. Beyond those two, you can create custom styles to adjust Claude's voice.